**What goes in `{project_id}` for the Compliance API attachments call? The project's name?**

No, the name won't do. For `GET /v1/compliance/apps/projects/{project_id}/attachments` in the Claude Compliance API, `project_id` is a string path parameter that holds the project's ID, in the form that the list endpoint returns it. An example of such an ID is `claude_proj_abc123`, which would give this path:

```
GET /v1/compliance/apps/projects/claude_proj_abc123/attachments
```

Copy the ID from the list endpoint's output and place it in the URL unchanged. The call then returns the files and project documents attached to that one project.